**Design note: adopting Claude Platform on AWS for a document-generation service**

*Context.* A team wants to produce PowerPoint and Excel files with Agent Skills, while keeping IAM as its access control system. Claude Platform on AWS offers Agent Skills for document generation and supports IAM with SigV4 authentication.

*Data processor.* On this offering Anthropic operates the stack and processes inference inputs and outputs. The team accepts that arrangement. The alternative is recorded for completeness: a developer who requires AWS alone to be the data processor should use AWS-operated Claude in Amazon Bedrock (`bedrock-mantle`) instead.

*Permissions.* Before writing any policy JSON, the team reviews the managed policies that AWS supplies for frequent access patterns, such as `AnthropicInferenceAccess` and `AnthropicReadOnlyAccess`. A custom policy remains an option when specific actions must be granted or denied on specific workspaces. In that case the author must also grant `sts:GetWebIdentityToken` and `sts:TagGetWebIdentityToken`, two AWS Security Token Service actions required of every API caller. `AnthropicFullAccess`, `AnthropicLimitedAccess`, and `AnthropicReadOnlyAccess` hold them already.

*Model lifecycle.* The service keeps its model name in configuration so that it can be changed easily. The reason is Anthropic's practice of regularly retiring older models when safer, more capable successors launch. Anthropic lists every API deprecation along with recommended replacements, and the team consults that list when planning upgrades.

*Before launch.* Because this AWS account has never used Claude Platform on AWS, outbound web identity federation must be enabled once. Without it every request fails with a federation error.